**Switching off the automatic denial of `cmd` deletions in Claude Code**

By default, Claude Code v2.1.283 or later refuses commands like `cmd /c rd /s /q C:\Users` from the PowerShell tool in every permission mode. One environment variable removes that refusal for `rd`, `rmdir`, `del` and `erase`. It has two limits: it works only from the environment that starts Claude Code, not from the `env` block of a settings file, and `Remove-Item` against a system path (a root, its top-level directories, or your home directory) is denied with or without it. In Windows CMD, set `CLAUDE_CODE_DISABLE_POWERSHELL_CMD_RM_DENY` like this:

```batch
set CLAUDE_CODE_DISABLE_POWERSHELL_CMD_RM_DENY=1
claude
```